Priya has just become an Owner of her logistics company's Claude Team organization, and her predecessor left no notes. She wants a single view of where the company's plugins come from and whether those sources are up to date.

That view is **Marketplaces** in Claude's **Organization settings**, which appears as a tab of **Plugins & skills** or as a separate page depending on the layout. A marketplace is a source of plugins, such as a synced GitHub or GitLab repository or one of Anthropic's catalogs. Every marketplace the organization draws from is listed there, each with its sync status and how many items it holds. When Priya selects one, its own page opens with the controls that decide when it syncs and which availability its plugins start with. These settings exist on Team and Enterprise plans.